**How to confirm Claude Sonnet and Claude Opus 4-series limits with the Python SDK**

The Models API on Claude Platform reports live limits for a model. Retrieving a model returns an object whose `max_input_tokens` attribute is the context window and whose `max_tokens` attribute is the maximum output.

1. Collect the aliases, the short IDs that name current models. Claude Sonnet has four: `claude-sonnet-5-6` for Claude Sonnet 5.6, `claude-sonnet-5-5` for Claude Sonnet 5.5, `claude-sonnet-5` for Claude Sonnet 5 and `claude-sonnet-4-6` for Claude Sonnet 4.6. The Opus 4 series has three: `claude-opus-4-8`, `claude-opus-4-7` and `claude-opus-4-6`, for Claude Opus 4.8, 4.7 and 4.6.

2. Retrieve each one with an existing SDK `client`, and add Claude Haiku 5.5 for comparison:

```python
aliases = [
    "claude-sonnet-5-6", "claude-sonnet-5-5",
    "claude-sonnet-5", "claude-sonnet-4-6",
    "claude-opus-4-8", "claude-opus-4-7", "claude-opus-4-6",
    "claude-haiku-5-5",
]
for alias in aliases:
    m = client.models.retrieve(alias)
    print(m.display_name, m.max_input_tokens, m.max_tokens)
```

3. Compare the output with the published figures. All four Sonnet models and all three Opus 4-series models are Active with 1M tokens of context and 128K tokens of output. Claude Haiku 5.5 is Active with those same limits, larger than the 200K and 64K of Claude Haiku 4.5.

A 4.x version number does not imply a smaller window: Claude Sonnet 4.6 and Claude Opus 4.6 have the full 1M. Published tables are cached, so prefer the values that the Models API returns when selecting a model at runtime.